Two teammates on a genealogy website run the same terminal command with identical Google Cloud variables. One is routed through the company's Google Cloud project. The other, working from a container image built long ago, sees no sign that the variables have any effect.

The command uses the `ant` CLI, and the intended target is Claude Models on Google Cloud (Anthropic managed), the Claude API that Anthropic operates behind Google credentials and Google Cloud Marketplace billing. The version is the thing to check. Releases of `ant` before 1.39.0 ignore settings such as `ANTHROPIC_GOOGLE_CLOUD_PROJECT` and `ANTHROPIC_GOOGLE_CLOUD_WORKSPACE_ID`, and they may send requests to the Claude API instead.

The old image should get the latest `ant`, meaning 1.43.0 or later; `ant apply` has a version requirement of its own. After upgrading, `ant auth status` should report `Google Cloud` as the active credential.